`permission_policy` sits inside `default_config` on an `agent_toolset_20260401` tool entry in Claude Managed Agents (beta). The code-review team pattern, made of an engineering lead, a concurrency reviewer and a test writer, gives it the value `{"type": "auto"}` on each of the three agents. The lead's entry adds a `configs` list that turns off `web_fetch` and `web_search`. This is the lead's `tools` argument to `client.beta.agents.create` in the Python SDK:

```python
tools=[{"type": "agent_toolset_20260401",
        "default_config": {"permission_policy": {"type": "auto"}},
        "configs": [{"name": n, "enabled": False} for n in ("web_fetch", "web_search")]}],
```